Decisions, context, meeting notes and blockers can be recorded by an AI assistant in a notes system whose tools include `note_save` and `note_list`. For a decision trail on a particular task, the assistant can use threaded comments through `comment_add` and `comment_list`. These two features are part of Saga — Project Tracker for AI Agents, a project tracker listed among the Claude marketplace plugins.